Calling Claude from Python with an Azure managed identity changes how the Anthropic client is built, while `client.messages.create(...)` works as usual. The example targets App Service, Functions or Container Apps, and `<APP_ID>` stands for the audience app registration's client ID.

```python
import os

import anthropic
import requests
from anthropic import WorkloadIdentityCredentials


def fetch_entra_token() -> str:
    response = requests.get(
        os.environ["IDENTITY_ENDPOINT"],
        headers={"X-IDENTITY-HEADER": os.environ["IDENTITY_HEADER"]},
        params={"api-version": "2019-08-01", "resource": "api://<APP_ID>"},
        timeout=5,
    )
    response.raise_for_status()
    return response.json()["access_token"]


client = anthropic.Anthropic(
    credentials=WorkloadIdentityCredentials(
        identity_token_provider=fetch_entra_token,
        federation_rule_id=os.environ["ANTHROPIC_FEDERATION_RULE_ID"],
        organization_id=os.environ["ANTHROPIC_ORGANIZATION_ID"],
        service_account_id=os.environ["ANTHROPIC_SERVICE_ACCOUNT_ID"],
        workspace_id=os.environ.get("ANTHROPIC_WORKSPACE_ID"),
    ),
)

message = client.messages.create(
    model="claude-opus-5-6",
    max_tokens=1024,
    messages=[{"role": "user", "content": "Hello from Azure"}],
)
```

The `credentials` argument receives the function that fetches the Microsoft Entra token, wrapped with the Anthropic IDs in `WorkloadIdentityCredentials`.